**Three questions a tool handler asks, and the fields that answer them**

Every handler for Claude API client tool calls has to learn three things: which function to invoke, what to pass it, and how to label the answer. For a weather request, those might be `get_weather`, the object `{ "location": "San Francisco, CA", "unit": "celsius" }`, and `toolu_01A09q90qw90lq917835lq9`. The argument object follows the tool's `input_schema`, and the label is unique to that one call so the result can be matched afterwards. They arrive as `name`, `input` and `id` on the `tool_use` block.